**Checking my memory on the Claude API: taking a workspace off a service account is a DELETE with the workspace ID at the end of the URL?**

Correct. The organization endpoint is named "Remove Workspace From Service Account", and both IDs go in the path, the service account's first and the workspace's last:

```
DELETE /v1/organizations/service_accounts/{service_account_id}/workspaces/{workspace_id}
```

That trailing `{workspace_id}` segment is absent from the add and list endpoints, whose paths stop at `/workspaces`. For authentication, the removal call has to carry an OAuth access token that has the `org:admin` scope. Admin API keys are not accepted for it. The token can be issued by `ant auth login --scope org:admin` or by a workload identity federation rule.